**Q: One of the tools I use isn't among the connectors tax-prep names. So I'm stuck, or Claude has to write raw API calls for it?**

Neither is the case. The tax-prep skill in Anthropic's small-business plugin describes its named connectors as "the tested paths, not a wall." If the owner wants the flow to use a tool that isn't connected or listed, Claude offers `build-connector`. That option checks the connector directory first and otherwise connects through Zapier, and it never hand-builds against a raw API. Once the connection exists, the tool joins tax-prep like any other optional connector, under the same approval gates.